**Is it normal for Claude Fable 5.2 to go quiet while calling tools?**

*Our chat UI shows only the model's text. Since switching, users sometimes stare at an empty pane while tool calls pile up in our logs, with no opening "here's my plan" either.*

Yes, both things are known behaviors of Claude Fable 5.2. It can work through an extended sequence of tool calls while writing very little for the user to read. It may also issue the very first call with no announcement of what it intends to do. Neither requires a change in your code to show up. If your product depends on narration to keep people informed during long turns, test for this when bringing prompts over to Claude Fable 5.2.